In an Agent Skill's `SKILL.md` frontmatter, `description` should state both the Skill's function and the situations that call for it. The wording should be specific and should include key terms. This field is part of the metadata that is pre-loaded into Claude's system prompt at startup, while the rest of `SKILL.md` is read only when the Skill becomes relevant.

```yaml
description: Extracts text from PDF files with pdfplumber. Use when a request involves reading PDF text.
```